A client relationship partner, used to capitalized headings and shaded panels, receives a company profile with plain white space and asks whether that look is intended. It is, under the first-page formatting rules of the fsi-strip-profile skill, from the investment-banking plugin in Anthropic's anthropics/financial-services repository.

The skill allows a white background only, with no boxes, fills or shading. Quadrant titles use Title Case rather than ALL CAPS, so the heading reads "Company Overview" and not "COMPANY OVERVIEW". Bullets open with a bolded key term, as in "**Market Position:** Leading global manufacturer...". The four quadrants are to be equally sized and aligned. The font is Arial unless the user or brand guidelines specify another, so the partner can get her firm's typeface by naming it.